At 50 or more pages, a contract counts as very long for the purposes of Anthropic's Legal Productivity Plugin. Claude's instruction in that case is to propose a two-stage approach: the most material sections come first, and a complete review comes afterward. This guidance is one of the notes in `/review-contract`, the plugin's skill for checking a contract against an organization's negotiation playbook.